The Titan Email plugin, which makes a Titan business account's email, calendar, tasks and contacts accessible to Claude, includes three calendar tools: `getCalendarList`, `getBusySlots` and `insertEvent`. Its Claude marketplace listing also shows `getCurrentTime` and a contacts tool, `lookupContacts`. The listing cautions that creating events notifies other people, so users should review that action before approving it.